The dsar-response skill in Anthropic's claude-for-legal privacy-legal plugin reads the team's process for Data Subject Access Requests (DSARs) under the `## DSAR process` heading of this file:

```
~/.claude/plugins/config/claude-for-legal/privacy-legal/CLAUDE.md
```

If the file records an internal service-level agreement (SLA) that is tighter than the legal deadline, the skill uses the internal SLA and notes the legal deadline as the backstop.